While testing a new Terraform module, a freelance infrastructure consultant wants to pull only a handful of his client's access roles instead of the complete list. He is reading them through `anthropic_beta_rbac_roles`, a data source in the Anthropic Terraform provider, which is in public beta. That data source has a single optional argument, `max_items`, a Number that sets the maximum number of items to fetch.

```hcl
data "anthropic_beta_rbac_roles" "sample" {
  max_items = 5
}
```

With this block, at most five RBAC Roles are fetched into the read-only `items` list. When the module is ready to work with every role, he can delete the line or write `max_items = 0`. An unset value and 0 mean the same thing: all items are fetched.